Marathon runners book race weekends through an agency whose agent looks up both flights and rooms. Its developer maintains a hand-written type fixer for each lookup and wants both gone. Strict tool use on the Claude API, which makes tool inputs follow your JSON Schema, works with multiple tools in one request. With the Python SDK, put `"strict": True` on every definition:

```python
client = anthropic.Anthropic()
response = client.messages.create(
    model="claude-opus-5-6",
    max_tokens=1024,
    messages=[{"role": "user", "content": "Plan Chicago to Berlin for 3 people, departing June 1, 2026"}],
    tools=[
        {
            "name": "search_flights",
            "strict": True,
            "input_schema": {
                "type": "object",
                "properties": {
                    "origin": {"type": "string"},
                    "destination": {"type": "string"},
                    "departure_date": {"type": "string", "format": "date"},
                    "travelers": {"type": "integer", "enum": [1, 2, 3, 4, 5, 6]},
                },
                "required": ["origin", "destination", "departure_date"],
                "additionalProperties": False,
            },
        },
        {
            "name": "search_hotels",
            "strict": True,
            "input_schema": {
                "type": "object",
                "properties": {
                    "city": {"type": "string"},
                    "check_in": {"type": "string", "format": "date"},
                    "guests": {"type": "integer", "enum": [1, 2, 3, 4]},
                },
                "required": ["city", "check_in"],
                "additionalProperties": False,
            },
        },
    ],
)
```

Headcounts are optional: `travelers` accepts 1 to 6 and `guests` 1 to 4. Inputs match their schemas and tool names are valid when the stop reason is `tool_use`, so confirm it at each step of the agent.